**What does the review command in Anthropic's commercial-legal plugin actually do?**

It checks an inbound contract against your team's own playbook. `/commercial-legal:review` is a skill in the Commercial Counsel plugin (commercial-legal), which lives in Anthropic's claude-for-legal repository on GitHub. It handles three kinds of agreement: vendor agreements, NDAs and SaaS subscriptions. The skill works out what kind of document it has been given from the titles, then routes it to the matching review skill, which is vendor-agreement-review, nda-review or saas-msa-review. Whatever those skills produce is integrated into a single memo. Like every output of the plugin, that memo is a draft for attorney review and not a legal conclusion.